The plan for a wedding seating-chart helper was to host it as static files with no server at all: guests' table preferences would go from JavaScript in the page straight to Claude. Before building it, the developer learns that the company's Claude API organization has a zero data retention (ZDR) arrangement with Anthropic.

That rules out the serverless design. Organizations with a ZDR arrangement cannot call the Claude API directly from a browser, because the API rejects their cross-origin (CORS) requests, which are requests that a web page sends to a different origin than its own.

The developer needs a back end of their own. The page posts the seating question to that back end, the back end sends the request to `api.anthropic.com`, and the answer travels back to the browser along the same path.